**Two expiring keys, two different owners**

Imagine that two environment keys in a self-hosted Claude Managed Agents deployment near their expiry together. One came from the Helm install, and you made the other by hand for workers that you run. The first question is where each key originated. For the chart-created key, upgrade the server chart with `helm upgrade` during its final 60 days. That upgrade does nothing for the hand-made key, because the charts look after their own key only. Replace the second key with the admin CLI, `cma-server-admin`, which sits in the release archive's top directory.